**Three transcript files from one Zoom stream**

Three transcript files can be built at once from a single Zoom stream: `transcript.vtt`, `transcript.srt` and `transcript.txt`. All three sit in a per-stream folder, `recordings/${streamId}`, made up front with a recursive `fs.mkdirSync`. As each segment reaches the `onTranscriptData` callback, an entry pairing the speaker's name (read from `metadata.userName`) with the spoken text, in the form `userName: text`, is appended to each file. The RTMS skill of the partner-built Zoom plugin shows this in its multi-format transcript example, which uses `@zoom/rtms`.

```javascript
const streamId = payload.rtms_stream_id;
const baseDir = `recordings/${streamId}`;
fs.mkdirSync(baseDir, { recursive: true });
```